# How Many Differentiators? Three Counts Compared

A differentiator is a way in which a product or approach stands apart from its competitors. The competitive-brief skill in Anthropic's marketing plugin (GitHub repository anthropics/knowledge-work-plugins) gives three different counts for differentiators, each attached to a different task. Two of them belong to the battlecard, the skill's one-page competitor reference for sales and marketing teams.

| Where it appears | Whose differentiators | Count | What accompanies them |
|---|---|---|---|
| Positioning pitfalls | Yours | The 1-2 that matter most | A warning against claiming too many |
| Battlecard, "Their Pitch" | The competitor's, as claimed | Top 3 | Its self-description and primary tagline |
| Battlecard, "Our Differentiators" | Yours | 3-5 | Why each matters to the customer, and proof |

The smallest count concerns positioning. Claiming too many differentiators is one of five pitfalls that the skill lists. The remaining four are positioning against a competitor rather than for a customer need, using category jargon the customer does not use, positioning on features rather than outcomes, and changing positioning so frequently that the market is confused.

The count of three describes the rival. "Their Pitch" reports what the competitor says about itself, so the three entries are its claims, set beside how it describes itself and the tagline it leads with.

The range of 3-5 is for your own side of the battlecard. "Our Differentiators" asks for specific ways your product or approach is different, and every entry states the differentiator, its importance to the customer and the proof behind it.